`/v1/memory_stores` is the raw HTTP base path for Claude Managed Agents memory stores, the workspace-scoped collections of text files that persist across sessions. Stores, their memories, and the memory versions that record changes are all reached beneath it. The feature is in public beta under the `agent-memory-2026-07-22` header, and adding `managed-agents-2026-04-01` to the same request returns a 400. The endpoints include:

```
POST   /v1/memory_stores
POST   /v1/memory_stores/{memory_store_id}/archive
GET    /v1/memory_stores/{memory_store_id}/memories
POST   /v1/memory_stores/{memory_store_id}/memories/{memory_id}
GET    /v1/memory_stores/{memory_store_id}/memory_versions
```